Enterprise-managed auth, available on Claude's Team and Enterprise plans, lets admins authorize a connector once for the whole organization. The connectors that can currently be provisioned through it are Amplitude, Asana, Atlassian, Canva, Crossbeam, Datadog, Figma, Granola, Linear, Lovable, Monday.com, Notion, Slack, Supabase and Unblocked. Any provider of an MCP (Model Context Protocol) connector can add support for Enterprise-managed auth.